A cluster administrator is asked whether the scoring stage of a binder project needs a GPU node, and the requesting scientist also wants to know where the results will appear. In binder-gauntlet, from Anthropic's `anthropics/life-sciences` repository, step 4 covers scoring, pose agreement and clustering, and it is a CPU step that typically takes minutes. On a cluster it can run in three places: in the utility pod, as a CPU-only job, or locally after the confidence files have been copied back. The administrator therefore allocates no GPU for it. The output is `scores/<batch>.csv`, with one row per candidate per predictor, so a candidate refolded by three predictors has three rows. These per-batch files are merged into `designs.csv`, which is where the scientist looks for the combined table.